**Every time I ask @Claude for marketing copy in Slack, I paste in the same reminders about headline capitalization and word choice. Is there a way to stop repeating myself?**

Yes. Save those rules to channel memory, which is what Claude Tag keeps for a Slack channel when someone tells it to "remember for this channel." Claude Tag follows the tone and terminology rules stored there, so a brand voice rule that you save once applies to every later draft in that channel. Because the memory belongs to the channel, your teammates' threads get the rule too.

No outside connection is needed, since brand voice rules work on Slack content alone. Keep each entry short, because long ones crowd out everything else.